A radio network gave its Helm install of a Claude Enterprise MCP tunnel the install name `playlist-tunnel`. A developer copying a command to identify the install's certificate authority (CA) edits the name once and is unsure whether that covers it.

It does not, because the CA fingerprint command contains `mcp-tunnel` twice: as the namespace in `-n mcp-tunnel` and as the secret name in `get secret mcp-tunnel`. An install with another install name uses that name in place of `mcp-tunnel`, so both change:

```bash
kubectl -n playlist-tunnel get secret playlist-tunnel -o jsonpath='{.data.ca\.crt}' | base64 -d |
  openssl x509 -noout -fingerprint -sha256 | cut -d= -f2 | tr -d : | tr A-F a-f
```

The output is the SHA-256 fingerprint to match under **Certificates** on the tunnel's page. The command is for release 3.0.0 or later without your own server certificate; earlier releases need the Anthropic account team, with no revocation until then.